A graduate student set up a documentation lookup tool for Claude Code weeks ago. Now he can't remember whether he made it just for this thesis repository, for all his projects, or for his lab mates too. He is about to open configuration files one by one and search for the name.

Claude Code answers this directly with `claude mcp get`. Each MCP server (a Model Context Protocol connection that adds tools) is saved at one scope: `local` for only you in this project, `project` for everyone who clones the project, or `user` for only you in all projects. Running the command with the server's name shows which scope contains its definition:

```bash
claude mcp get claude-code-docs
```

He replaces `claude-code-docs` with whatever name he gave the server when he added it.